**JSON formatting and key order under preserved thinking**

JSON formatting and key order have no effect on the prefix check, the Claude API's test that `system`, `tools`, and earlier messages still match what preceded a thinking block. The API parses the JSON first and compares the result, so these two messages are equal for a model with preserved thinking such as Claude Fable 5.2:

```json
{"role": "user", "content": "Plan my route."}
```

```json
{
  "content": "Plan my route.",
  "role": "user"
}
```

Changing the words of an earlier message is a different matter and fails the check.